**Self-hosted runner additions in Claude Code 2.1.347**

The self-hosted runner gained secret rotation without a restart in Claude Code 2.1.347: the orchestrator picks up a new secret from `--environment-secret-file`. For low memory on Linux, the release added a log warning and two `/metrics` gauges. It also added `connected` and `last_error`, which show why a runner isn't polling, to this endpoint:

```
GET /healthz
```